A secondary-school biology teacher finds a paper he would like to read before a lesson, but the publisher's page asks for payment. He has no university library behind him and wants to know whether a lawful free copy exists somewhere.

Scholar Sidekick, an MCP plugin listed in the Claude marketplace, includes a tool for this called `checkOpenAccess`. For a given citation it returns the paper's open-access (OA) status, along with the best legal landing-page or PDF URL. The information comes from Unpaywall. The URL may lead to a landing page or directly to a PDF.

`checkOpenAccess` is one of the plugin's three single-citation checks, alongside `checkRetraction` and `verifyCitation`. If the teacher has several papers in mind, each is checked on its own.